**Q: Okay, I keep mixing up two helpers. `NewTextBlock` and `NewUserMessage`: which one goes inside which when I build a Claude request in Go?**

The text block goes inside the user message. `anthropic.NewTextBlock` wraps your string as a block of text, and `anthropic.NewUserMessage` turns that block into a message from the user. The result goes into the `Messages` slice, whose type is `[]anthropic.MessageParam`. A complete set of basic parameters in the Claude API Go SDK looks like this:

```go
params := anthropic.MessageNewParams{
    Model:     "claude-opus-5-6",
    MaxTokens: 16000,
    Messages: []anthropic.MessageParam{
        anthropic.NewUserMessage(anthropic.NewTextBlock("What is the capital of France?")),
    },
}
```

`Model` names Claude Opus 5.6 by its plain string id, and `MaxTokens` is set to 16000. Send the request with `client.Messages.New(context.Background(), params)`.